**Showing only my own tips in Claude Code**

*Question:* I set `excludeDefault` to `true`, yet Claude Code's built-in spinner tips still appear. I thought it removed them unconditionally.

*Answer:* There's an exception. In `spinnerTipsOverride`, `"excludeDefault": true` hides the built-in tips and leaves only yours, but when Claude Code can't load any of your tips, it stays with the built-in rotation so the spinner isn't empty. That happens, for example, when the file named in `tipsFile` doesn't exist or when every entry is invalid. Check the location as well: `excludeDefault` is honored from user settings, the `--settings` flag, and managed settings, not from project or local files.

```json
{
  "spinnerTipsOverride": {
    "excludeDefault": true,
    "tips": ["Run /review before opening a PR"]
  }
}
```